Anthropic's article "Agents you can coach: how Asana builds human-agent teams with Claude" recommends thinking through and structuring work before agents act on it. First, bring the unstructured pieces of the day, such as an idea, a Slack conversation, or notes spread across docs, to Claude. Next, use Claude as a thinking partner and talk the idea through until the next steps are clear. Finally, log the actionable items to the Work Graph, Asana's model of tasks and projects, where agents and colleagues can pick them up.